No Slack channel gets more than 3-5 bullet points in the multi-channel digest that Claude is asked to write, and those bullets are meant to concentrate on actionable or noteworthy items. Four kinds of content count as a channel's key activity: its main topics, the decisions made, the questions raised and any notable messages. These rules for summarizing come from `channel-digest`, a command of the partner-built Slack plugin in the GitHub repository anthropics/knowledge-work-plugins.